When an agent on a self-hosted Claude Managed Agents server runs a `bash` command, your client code does not execute it. The same holds for the agent's other built-in tools. To know where such a call runs, look at the environment that the session was started with: the execution happens on something serving that environment, and that component is called a worker.